**Design note: keeping context management on a 1M-token model**

*Question.* Our research agent on the Claude API can run on Claude Sonnet 4.6 or Opus 4.6, which provide a 1M-token context window. Do we still need to manage what sits in that window?

*Decision.* Yes. We keep the working set, meaning the content currently in the window, lean.

*What the larger window buys.* More verbatim detail can remain in context, and lossy operations such as compaction (replacing prior turns with a summary) can be spaced further apart.

*What it leaves unchanged.* Stale tool results accumulate at the same speed on a 1M model as on a 200K model. Only the location of the hard limit moves. Two costs also follow the amount of content in the window rather than the window's maximum. One is context rot, the decline in accurate recall as the token count grows. The other is prefill latency. Both rise long before the hard limit is in sight.

*Reference point.* A Claude Cookbook demo dated March 20, 2026 had an agent read eight research documents. Unmanaged, its context peaked at 335,279 tokens. With compaction, tool-result clearing (dropping old tool outputs) and the memory tool (notes in persistent storage) all enabled, the recorded peak was 169,938 tokens, and the run ended after 13 turns at 13,749 tokens. It used the betas `context-management-2025-06-27` and `compact-2026-01-12`.

*Caveat.* That demo triggered clearing at 200,000 input tokens and compaction at 180,000. Those thresholds were set so that the effects would be easy to see, so we do not treat them as production defaults.